Dana starts Claude Code with `--mcp-config` to load an internal MCP server whose auth headers come from a script called by a relative path. Some of her sessions have Claude enter a worktree partway through, and she wants the script to be found on every reconnect.

The script is the server's `headersHelper`, a command Claude Code runs fresh on each connection to generate headers. For a server supplied through `--mcp-config`, through the SDK's `mcpServers` option or `setMcpServers()` method, or declared in an agent file in the project, the helper runs in the session's primary working directory. That holds only until Claude enters a worktree mid-session, so Dana can't count on her relative path afterward.

Anyone whose sessions enter worktrees should use an absolute path in the command:

```json
"headersHelper": "/opt/bin/get-mcp-auth-headers.sh"
```